A unified Claude pilot in Claude Enterprise gives a small group the combined chat and Claude Cowork experience first, and it can yield four things. It shows the same members' spend before and after the move. It reveals what members start handing to Claude and what they say about it. It shows who nears or reaches a spend limit and how requests for more arrive. It demonstrates what a change to a spend limit or model setting does before it applies to everyone. An organization that moves all together has the same data and controls, and adjusts as it goes.